**Turn-based and goal-based loops in Claude Code compared**

A loop, for the Claude Code team, is an agent repeating cycles of work until a stop condition is met. Two of the types that the team described on June 30, 2026 start from a prompt but differ in who decides that the work is finished.

| | Turn-based | Goal-based (`/goal`) |
|---|---|---|
| Trigger | A user prompt | A manual prompt in real time |
| Stop | Claude judges the task complete or needs additional context | Goal achieved, or maximum number of turns reached |
| Best for | Shorter tasks outside any regular process or schedule | Tasks with verifiable exit criteria |
| Managing usage | Specific prompts, and better verification through skills to cut turns | Specific completion criteria and explicit turn caps, such as "stop after 5 tries" |

In the turn-based case, the stopping decision rests on Claude's own judgment. With `/goal`, the user defines what done looks like, so Claude does not have to determine what is "good enough" and end the loop early. Each time Claude tries to stop, an evaluator model checks the user's condition. It sends Claude back to work until either the goal is met or the number of turns that the user defined has been reached.

The team gives this mechanism as the reason that deterministic criteria, such as a number of tests passed or clearing a certain score threshold, are so effective. Its example combines a threshold with a cap:

```
/goal get the homepage Lighthouse score to 90 or above, stop after 5 tries.
```